**Explore and artifacts whose creator has left**

Explore treats a departed creator's Claude artifacts differently by plan. On Enterprise plans, they stay on Explore only if someone turned on "Show on Explore," an owner added them, or they're featured. On Team plans, any that were showing stay on Explore. An owner or Admin can remove them. Separately from Explore, artifacts shared with your organization stay shared after their creator leaves.